Mechanics at a bicycle repair chain confirm part orders that an agent proposes. Sometimes a proposal turns into an error before anyone touches it, and the developer wants the list of possible causes.

In Claude Managed Agents (beta) with async tools, calls belong to scripts that the agent starts. Whenever the server ends a script, it closes that script's open calls, even ones still waiting for your answer. Scripts end in cases such as these:

- You interrupt the agent.
- The agent ends the script.
- The server can't resume the script.
- The thread's open scripts pass their memory limit.
- The session is at its budget and a rule at the cap applies.
- An error ends the scripts.
- A stop other than the budget fails a workflow run's thread.

Each closed call gets a result with `is_error` set to `true`, which tells the app to withdraw the proposal.